**Okay, I've added Windsor.ai for CRM to Claude but I have no idea how to hook up my Zoho account. Is there something built in that walks me through it?**

There is: the crm-get-started skill in the Windsor.ai for CRM plugin sets the plugin up and gets you to a first answer. It covers signing in to the Windsor.ai CRM MCP (Model Context Protocol) server and connecting your CRM, and Zoho CRM is one of the supported options. The same skill connects HubSpot, Salesforce, Pipedrive, GoHighLevel or ActiveCampaign. It also handles reconnecting, so it applies when a CRM that you linked earlier needs to be connected again.